**I've always put my server's flags after `--` in the MCP Inspector web client. I assume `--cli` mode works identically?**

No, the CLI client reverses it. With `mcp-inspector --cli`, everything *before* the bare `--` is the target (the server command plus its flags), and everything after it is the Inspector's own options:

```bash
mcp-inspector --cli node build/index.js --config /etc/myserver.conf --verbose -- --method tools/list
```

In that line, `--config` and `--verbose` belong to the server and `--method tools/list` belongs to the Inspector. If you omit the separator, the CLI treats only the leading run of arguments that don't start with a dash as the target, which here is `node build/index.js`. A server that takes flags therefore needs the `--`. The web and TUI clients are the ones that send post-separator arguments to the server.